**Q: Our sales lead wants a "buy now" ask in the first nurture email. How does the lead nurture template in Anthropic's Marketing plugin order things?**

It holds the direct ask until last. The lead nurture template in the plugin's `email-sequence` skill is 4-6 emails over 3-4 weeks. It begins with value-first educational content, moves to pain point identification, then to solution positioning with proof, and then to social proof and results. Two calls to action (CTAs) close the series: a soft CTA such as a trial, demo or resource, and finally a direct CTA to buy, book or sign up. The skill presents this order as a starting framework, to be adapted to the user's goal and audience.